The Microsoft 365 connector lets Claude search SharePoint across an organization's tenant, which is the organization as it exists in Microsoft Entra. Each search runs with the permissions of the person whose account is connected, so Claude reaches only the SharePoint content that person can already reach. Administrators have no way to limit the connector to specific SharePoint sites.